The Research Desk, a Claude Managed Agents workshop in anthropics/cwc-workshops, states that its point is the fan-out/fan-in shape of long-running agent systems. In that shape, many sessions feed one durable body of knowledge, and a long-lived server that holds the credential orchestrates them. The fan-out, one filing analyst per ticker, is run by the app's own server, and the workshop's README says it "keeps running with your laptop lid closed".